Facing a screen of options in AWS, the developer of a meeting-notes summarizer is unsure what kind of encryption key to make for the company's Claude data. Claude's customer-managed encryption keys (CMEK) with AWS KMS call for specific settings. He opens the AWS KMS console, switches to the key's region, goes to **Customer managed keys** and clicks **Create key**. On the Configure key step, these options must be selected:

- **Key type:** Symmetric
- **Key usage:** Encrypt and decrypt
- **Advanced options > Key material origin:** KMS
- **Advanced options > Regionality:** Single-Region key

The last two sit under Advanced options, so he confirms them there before clicking **Next**. On the Add labels step, he enters an **Alias** for the key, such as `anthropic-cmek`, and continues.